**`claude_code_user_marketplaces_updated`**

The `claude_code_user_marketplaces_updated` activity in the Claude Compliance API feed (`GET /v1/compliance/activities`) records that a user's Claude Code plugin marketplace selections were updated on Anthropic servers. It includes a required boolean named `deleted_all`, which is true when all of the user's marketplace selections were removed in one request. The `actor` field is required as well.